**Localized searches, capped fetches and chosen domains**

A research agent built on Claude Managed Agents (beta) might need search results for a particular location, a ceiling on how much content it fetches, or control over which domains it reaches. None of these requires switching web access off. All three are configured through the `web_search` and `web_fetch` entries in the `configs` array of `agent_toolset_20260401`, the built-in toolset. This doesn't apply on Amazon Bedrock, where both web tools are unavailable.